Messages arriving through `postMessage` from an untrusted origin are dropped by one line, `if (event.origin !== 'https://trusted-domain.com') return;`. Messages that pass the check are routed by `type`, with cases such as `MEETING_STATUS` and `LEAVE_MEETING`. This order, origin check first and type switch second, is how Web SDK Embedding, a guide in the Zoom plugin for Claude, writes the `message` listener for both the parent page and the Zoom iframe.